**No terminal or connectors, and no setting to enable them**

A Windows user running a Claude Code Desktop session inside a WSL 2 distribution might find the integrated terminal missing, connectors missing, or both gone. Searching through settings won't help, because no option there enables them for a WSL session. What to do depends on how Desktop is set up, and anyone signed in with a Claude account should update Claude Code Desktop.